**Fetching one workspace: SDK versus CLI**

*My Python code calls `retrieve` on workspaces. Porting it to a shell script with `ant`. Same command there, right?*

Don't count on a one-to-one port. For Admin API workspaces (`/v1/organizations/workspaces`), the SDK accessor, `client.beta.organization.workspaces` in Python, lists five methods: `create`, `retrieve`, `list`, `update` and `archive`. The CLI group `ant beta:organization:workspaces` lists four: `create`, `list`, `update` and `archive`. `retrieve` is the one missing from the CLI's set.

You can keep the single-workspace lookup in the SDK, or work from the listing in your shell script:

```bash
ant beta:organization:workspaces list
```

If you add `--limit` to that command, it caps the results rather than setting a page size, so a low value can leave out the workspace you're looking for.